**Code that can see session `Authorization` and the proxy's key**

The key and other files of Claude Code's self-hosted Agent Proxy are readable by one operator-installed executable, which is also shown the bodies and the `Authorization` value that every session sends. None of that material should end up in its logs or in storage, and untrusted code should not be put in this position. The executable in question is the request hook, the file named `request` in the folder set by `SELF_HOSTED_AGENT_PROXY_HOOKS_DIR`.